Showing Claude's words as they arrive in a Python app takes two steps: ask the Messages API for a stream, then display each piece of text. With the Anthropic Python SDK, the arguments from an existing `client.messages.create()` call carry over unchanged. Set `ANTHROPIC_API_KEY` in the environment so that `anthropic.Anthropic()` finds the key, open a `with` block on `client.messages.stream()`, and iterate over `stream.text_stream`.

```python
import anthropic

client = anthropic.Anthropic()
question = (
    "Explain what a load balancer does, "
    "in three short paragraphs."
)

with client.messages.stream(
    model="claude-opus-5-5",
    max_tokens=1024,
    messages=[{"role": "user", "content": question}],
) as stream:
    for text in stream.text_stream:
        print(text, end="", flush=True)
```